**How to review a plant's ERP scope in Claude for Manufacturing**

The `onboarding` skill in the Claude for Manufacturing plugin stores its findings about a plant's ERP in the plant profile. The sample at the end of its reference file `erp-scope.md` works as a checklist for a finished profile. Its subsidiary, locations, people and dates are made up, so compare the shape and ignore those values.

1. **Count the lines under `### ERP scope`.** The NetSuite sample has Record types, Subsidiary, Locations, Parts, Part revision, Cost fields, Production work orders, Source of truth, and RFQ stale after. The last one is the number of business days an inquiry may wait on the customer, shown as `5 business days (default, not plant-set)`.

2. **Look for anything missing.** An unanswered line should still be there, saying **not set**, with a matching entry on the gaps list. The reference file forbids omission because an absent line reads as "nothing to configure."

3. **Check the normalization table.** A normalization is an approved fix that matches one spelling of a value to another. The template gives each rule its own row:

```markdown
### Approved normalizations

| Rule | Source spelling | Matches | Approved by | Date |
|---|---|---|---|---|
| format drift | `4471B` | `PN-4471-B` | J. Okafor | 2026-10-13 |
| leading zeros | `451` | `00451` | J. Okafor | 2026-10-13 |
```

The first sample row handles format drift, where `4471B` stands for `PN-4471-B`. The second handles leading zeros, where `451` stands for `00451`. Rows are added by the `data-consolidate` skill when the user approves a fix, and every later run, attended or overnight, applies only the rules listed.